A museum's audio-guide app lets visitors ask questions aloud, and an agent on the Claude API can search the collection database. The test suite has sixty questions about specific paintings, each passing if the agent searches. It scores 100%. In the galleries, the agent also searches when a visitor says "thanks" or "repeat that."

The eval lacks both-directions coverage, which pairs cases where a behavior should occur with cases where it should not. A suite that asks only "does the agent search when it should" hands a perfect score to an agent that always searches.

The developer adds the second kind: "does the agent not search when it shouldn't." These cases use greetings, requests to repeat, and questions already answered in the conversation, and they pass only when no search happens. An always-search configuration now fails them.